**We'd be automating refunds and cancellations, where mistakes really hurt. I recall a CEO picking Claude Sonnet as most accurate for exactly that. True?**

You remember it correctly. Chyngyz Dzhumanazarov, a co-founder and CEO quoted on Anthropic's customer support solutions page, said: "Claude Sonnet delivers the best accuracy, which is crucial for our highly sensitive use cases like refunds and cancellations." This is one executive's judgment about his or her own company's workloads. The quote says Claude Sonnet without a version number, gives no accuracy score and does not list the alternatives that were compared, so it supports Sonnet's use for refunds and cancellations as a customer testimonial and not as a benchmark.